Deleting or cutting the wrong layer is possible in Claude Design when you work from the list of layers in the properties panel. Moving to a row with the Up and Down arrows may leave a different item selected on the canvas, and that canvas selection is what Delete, Backspace, and Cmd+X (Ctrl+X on Windows) affect. Avoid this by pressing Return (Enter on Windows) on the row beforehand. Space also selects the row's layer, and a second Return on a text layer begins editing. Right arrow expands and then enters a row; Left arrow collapses and then exits.